**Q: What counts as a "service incident" for Claude, and how is it different from Claude just being busy?**

A service incident is a disruption in which Claude is unavailable or significantly degraded for all or most users. It reflects an actual technical problem with Anthropic's systems. Being busy is a capacity constraint: Claude's infrastructure is handling high demand system-wide but is functioning normally, and the issue is temporary, so retrying in a few minutes is the advice. The two are also reported differently. Confirmed incidents are listed at status.claude.com, while capacity issues are not shown there.